**Q: Checking myself: work-for-hire wording doesn't reach everything a US independent contractor produces, correct? What does Anthropic's ip-legal plugin say about it?**

Correct, on the account given in the `/ip-clause-review` skill of the ip-legal plugin in Anthropic's claude-for-legal repository. The skill describes US work-for-hire doctrine as statutory, citing 17 U.S.C. § 101, and says that for independent contractors it applies only to enumerated categories. Elsewhere the position differs. According to the skill, the UK implies assignment in the employment context but not always for contractors, and civil-law jurisdictions handle the question differently again. Work-for-hire is one of four topics that Claude is told to flag in the memo's jurisdiction note.